Nadia is a developer supporting a payer's clinical review team, and she does most of her work in Claude Code. She has seen colleagues upload a zip file in Claude.ai to get help with prior authorization packets, and she wants the same capability where she already works.

The Prior Auth Review sample skill can be installed in Claude Code with two commands, run in this order:

```
/plugin marketplace add anthropics/healthcare
/plugin install prior-auth-review@healthcare
```

The first command adds the `anthropics/healthcare` marketplace, and the second installs `prior-auth-review` from it. The skill digests request packet documentation, performs initial checks that a human reviewer must verify, summarizes the argument for medical necessity, and confirms that required documentation is present. Nadia should review the README.md file before using it, since it is a sample intended as a starting point to customize for her team's use cases.